**A few people with company addresses aren't in our identity provider. What happens to them when we run a Claude Enterprise domain claim?**

They get locked out. A domain claim migrates personal Free, Pro, and Max accounts on your verified domain into the Enterprise workspace. Anyone who isn't in your organization's identity provider (IdP) can't sign in to that workspace, and their personal account is deactivated at the 30-day deadline. Your IT team then has to add them to the IdP before they can sign in.

Prevent this at two points. Before enabling the claim, add every user who needs access to the IdP. Before the migration deadline, make sure that all affected users are in it.